**Every Claude token-counting URL ends in `/v1/messages/count_tokens`, right? I just need the Google managed hostname to put in front of it.**

Google Cloud (Google managed) is the exception to that pattern. Its path ends in `count-tokens:rawPredict`, with a hyphen in `count-tokens`, and `/v1/messages/count_tokens` doesn't appear in it. Send a POST request to:

```
https://aiplatform.googleapis.com/v1/projects/$ANTHROPIC_VERTEX_PROJECT_ID/locations/global/publishers/anthropic/models/count-tokens:rawPredict
```

The host is `aiplatform.googleapis.com`, your project ID takes the place of `$ANTHROPIC_VERTEX_PROJECT_ID`, and the path continues through `locations/global` and `publishers/anthropic/models/`. This is how you reach Claude's Token Count API, which counts a Message's input tokens without creating it, on the Google managed route. The ending that you expected does hold for Google Cloud (Anthropic managed) and for Microsoft Foundry.